**Fail-closed production releases in Claude Code**

Fail-closed means a production release is denied if its safeguard breaks. Claude Code achieves this when `release` is left off the production allowlist and the job runs with `--permission-mode dontAsk`, which denies calls that would prompt. Because that mode still runs calls a PreToolUse hook approves, the hook's allow becomes the sole path to a release. `rollback` remains allowlisted in production, as it is a runbook approved in advance.